Per-message effort, the Claude API feature that sets effort through a system message and a beta header, is governed by rules of placement and timing. The system message must go in a particular place, a change takes effect at a defined point, and it holds for a defined span. Effort here means the level that trades cost against quality. The page `https://platform.claude.com/docs/en/build-with-claude/effort-per-message.md` sets out these rules along with the feature's errors, its restrictions, and the platforms and models that support it.